The `disable_parallel_tool_use` option, when set to `true`, is not supported alongside programmatic tool calling on the Claude API. Programmatic tool calling is the feature in which Claude writes code that calls your tools from a code execution container, and it requires the code execution tool at version `code_execution_20260120` or later. A request that is meant to use the feature should leave `disable_parallel_tool_use: true` out. The option is one of three incompatibilities, together with `strict: true` tools and forcing a programmatic call through `tool_choice`.